**Why Claude's Bash tool misses direnv variables**

Some projects set different environment variables depending on the current directory. Tools such as direnv apply them automatically in a shell, but the Bash tool in Claude Code doesn't follow those changes by itself. The fix relies on a file that Claude Code executes as a script preamble ahead of every Bash command, `CLAUDE_ENV_FILE`. Two hooks (shell commands triggered by events) write to it: one fills it for the launch directory, and another refreshes it whenever Claude moves to a different directory. Their events are `SessionStart` and `CwdChanged`, respectively.